The director of a small charity in Ottawa plans to hire a coordinator, look for funding and prepare for tax time. She wants to know which parts of the assistant were built for American rules. The currency and locale rule in Anthropic's Small Business plugin lists the flows scoped to the US today:

- `tax-season-organizer` and `/tax-prep`, for US federal estimates and 1099s
- the opportunity sources in `grant-rfp-writer`, which are US federal and state portals
- the onboarding paperwork list in `hiring-screener`, which covers US forms
- the offer letter in `job-post-builder`, which uses US employment terms and already carries a jurisdiction disclaimer

The rule tells such skills to check the stored `Country` before running the country-specific path. For her Canadian charity, a skill should state the mismatch in one line and say what it can still do.